The AI Integration guide in the Zoom plugin for Claude, part of Anthropic's knowledge-work-plugins repository, lists two skills as needed for building AI features on Zoom meetings. The first, `rtms`, is marked as the primary skill and covers real-time media access. The second, `zoom-meeting-sdk` in its Linux form, is listed for meeting bots. The guide names no other skills under its "Skills Needed" heading.